Claude Fable 5.2 was trained on data up until June 2026, and so was Claude Fable 5.1. The higher version number does not come with a later knowledge cutoff, which is the date where a model's training data ends. Both Fable versions may be unaware of events or information from after June 2026, so their answers about more recent events may not be accurate.